An integration test at a parcel-locker support service fails right after a key change. The C# test swaps the encryption key, immediately fetches the project's settings, and asserts that the previous key is in the retired list.

The assertion expects too much. The service uses Enterprise Frontier Safeguards (EFS, in beta) on Google Cloud's Agent Platform, with Cloud KMS keys set through the beta data controls API on the Claude API. An old key moves to `retired_keys` only after EFS stops using it for new data, which need not be the moment the setting changed. In C# and Go the field is `RetiredKeys`; in Java and PHP it is `retiredKeys`. The test should retrieve the data controls again later. A key that is missing from the list is not safe to disable: it must keep working, with its granted access, until the `expires_at` time (`ExpiresAt` in C#) listed once it is retired.